**Q: I saved my headers yesterday for Inference hooks in claude.ai. When I run the connection test today, it uses those saved values, correct? And what does a pass tell me?**

It doesn't use them. **Test connection** sends a synthetic test prompt to the URL and headers currently in the form, so re-enter any stored header values before you test.

A successful result for your Claude Enterprise organization reports two things. The first is whether your AI security server returned an allow or a deny verdict for the test prompt, which exposes a deny-everything default before you begin enforcing. The second is the round-trip time Anthropic measured for that single request, made on a new connection and including the connection handshake.